To see the "clear context" option in plan mode after Claude Code 2.1.81 began hiding it by default, a user sets:

```json
"showClearContextOnPlanAccept": true
```

That version also addressed MCP servers that lack Dynamic Client Registration. For those servers, Claude Code's MCP OAuth was updated to support Client ID Metadata Document, abbreviated CIMD and also identified as SEP-991.